Jonas runs a video-processing dashboard where an agent launches encoding commands in the background. He wants each row to read "ran for 42 seconds", and he currently keeps a stopwatch of his own in application code.

With the TypeScript Agent SDK, the `SDKTaskNotificationMessage` sent when a background task ends has two fields named `duration_ms`, one at the top level and one inside the `usage` object. For a shell command's running time, the one to read is outside `usage`.

```typescript
function runtimeLabel(message: SDKTaskNotificationMessage) {
  return message.duration_ms === undefined
    ? "not timed"
    : `ran for ${message.duration_ms / 1000} seconds`;
}
```

The top-level field requires Agent SDK v0.3.334 or later. Claude Code omits it for a command it couldn't time, such as one that failed to start, which is why the function has a fallback label.